**Claude apps gateway quickstart: the minimal setup path**

The Claude apps gateway quickstart brings up a self-hosted gateway that sits between developers' Claude Code clients and a model provider. Its path is short: register an OAuth client in the corporate identity provider (IdP), provision a PostgreSQL database, write a `gateway.yaml` file, run the gateway next to Postgres with Docker Compose, and verify sign-in end to end. The example upstream, meaning the provider that serves inference, is Amazon Bedrock. Switching to a different provider means swapping the `upstreams` block in `gateway.yaml`.